# Adapting a tool-using Claude request before batching it

Batched Claude requests always run with the default server timeout, and they have no access to Async tools. A request that relies on either needs editing first. Take out the beta `server_timeout_minutes` parameter, the `wait_20261101` tool, and any `status` field on a `tool_result` block. Any one of them left in place causes a validation error from the Message Batches API.